**What a team lead gets from one add-on**

Inés leads three developers at a small museum-ticketing company that hosts on Vercel. Before recommending a new add-on for their coding tool, she wants a short answer to give the team: what does it actually do on release day, during a bug hunt, and when a new project begins?

The Claude marketplace listing for the Vercel plugin for Claude Code names three key features, and they line up with her three moments. For release day, it offers one-command production deployments. For a bug hunt, it offers live log streaming with the `--follow` flag, which serves real-time debugging because log output arrives as it is produced. For a new project, it offers streamlined project setup with environment variable management.

The plugin's slash commands are `/deploy`, `/vercel-logs` and `/vercel-setup`, covering deployment, logs and setup in that order.